After requesting an organization invite by its ID from the Claude API, a client receives one object describing that invite. The request in question is `GET /v1/organizations/invites/{invite_id}`, the beta endpoint known as Get Invite, and the Claude API reference gives the returned object's type the name `BetaOrganizationInvite`.